RIA Sign, a Claude marketplace plugin for electronic signing via WhatsApp, works with contract text in three ways. It can draft a contract from a plain-language description, it can send contract text that the user already has, and it can save reusable contract templates. Those templates contain placeholders, which each signer fills in at the time of signing.